**Entry rules in Claude Code's `telemetry` mod**

Claude Code's `telemetry` mod lets nothing free-form reach an analytics row. An event name, a feature name and a `reason` must each be a snake_case token. A property's value must be a finite number, a boolean, or a Choice, which is a string named together with the list it is chosen from. These rules apply under `$.telemetry.log` and `$.telemetry.mark` alike, with at most 20 properties to an entry. An entry that breaks a rule is refused before anything is queued.